**My test of a speed tweak came back murky. I assume inconclusive means I throw it out?**

Not automatically. A measured latency search on a Claude API workload has a status for this case: "can't tell". A change measured alone against your current setup gets it when its quality lands within the noise of the quality bar (the level a configuration must clear on your eval), or when its seconds are within the noise. What happens next depends on the point estimate. Where that estimate is favorable, the change stays in play, and it gets another look when sets of changes are tried together on the best model, effort and thinking configurations.